An organization can have fast mode enabled while a Claude Code user behind a gateway still reads "Fast mode has been disabled by your organization". One explanation is that Claude Code assumed the answer and never sent its availability request. It makes that assumption when there is no claude.ai login, no API key and no successful check in its cache, and the only credential in use is `ANTHROPIC_AUTH_TOKEN`.